"Summarize from here" and the `/rewind` slash command can both be used in Claude Code to have Claude summarize its learnings and create a handoff message. Anthropic's April 15, 2026 guide on session management compares that handoff to a message sent to the previous iteration of Claude from its future self, one that tried something and found it didn't work.